Weeks of discovery work shrank to days in one healthcare AI project because the client came prepared. Before the build, the client already had user personas, its program content, escalation guidelines, and a personality document. That client was Wondr Health, whose weight management program is offered through employer-sponsored benefits plans. Its engineering partner was Blank Metal, working across a three-sprint engagement, and the product was Wonda, a Claude-powered AI coaching layer that extends Wondr's human coaches.